Mei is planning Claude access for a software company with eight departments. Her draft copies the same common features into eight separate roles, and every future change would mean eight edits.

Custom roles on Claude Enterprise plans are designed for layering, because permissions from a member's roles add together. One base role covers the common features, and additional roles add specific capabilities and admin permissions.

Mei can assign a "Standard Access" role with web search and memory to an "All Users" group, and a "Developer" role with Cowork and Claude Code to an "Engineering" group. An engineer in both groups gets all four features: web search, memory, Cowork, and Claude Code. Someone only in "All Users" gets the first two.

She sets this up in Organization settings > Roles. The members' role must be "Custom," and each feature must be enabled at the organization level.